**Querying SNOMED CT from Claude without changing it**

Terminology data stays unmodified when Claude looks up a SNOMED CT concept, validates a code, walks the hierarchy or expands a value set through SNOMED International's connector. The reason is that each of its tools reads and none of them writes. This read-only design is stated in the Claude marketplace listing for the connector, SNOMED CT Terminology.